**For a missing resource, an MCP server returns -32002, right? That's what I coded last time.**

That was correct for Model Context Protocol (MCP) version 2025-11-25 and earlier. In version 2026-07-28, `-32602` replaces it, and implementations MUST NOT emit `-32002`. Clients have a different rule: they SHOULD still accept `-32002` from servers that implement earlier versions.

Check your code for `-32042` as well. It meant URL elicitation required, existed only in 2025-11-25, and also MUST NOT be emitted by implementations of 2026-07-28.

Neither number will get a new meaning, because codes defined by earlier protocol versions stay reserved and will not be reused. A 2026-07-28 server therefore sends `-32602` when a resource is not found.